**Porting guide: moving a Python session loop to another Claude SDK**

A Python script that visits every Claude Managed Agents session needs no cursor handling. With `client` as an SDK client, iterating over the list call is enough, because the SDK follows the `next_page` cursor in each response. The Sessions API is in beta, and the call sits under `beta`.

```python
for session in client.beta.sessions.list():
    print(session)
```

TypeScript is the closest port. The list call is iterated directly, with `for await`:

```typescript
for await (const session of client.beta.sessions.list()) {
  console.log(session);
}
```

Five other SDKs expose auto-pagination through a named method, and the name differs in each language:

- In Go, call `client.Beta.Sessions.ListAutoPaging()`.
- In Java, chain `client.beta().sessions().list().autoPager()`.
- In C#, await the list first: `(await client.Beta.Sessions.List()).Paginate()`.
- In PHP, use `$client->beta->sessions->list()->pagingEachItem()`.
- In Ruby, use `client.beta.sessions.list.auto_paging_each`.

Go builds the behavior into the name of the list method itself. Java, C#, PHP and Ruby apply a further method to the result of the list call.

One limitation survives every port: the iterator runs forward only. A program that must return to an earlier page reads the `prev_page` field from a response and supplies it as the `page` parameter of a new request. That field is `null` on the first page, and `GET /v1/sessions` is the only endpoint that returns it, so the technique does not extend to other lists.